**My unanswered last message has a progress update reading "120 passed so far". I left out Claude's response and more output came in. Must I scrub "so far" and send just the newest text?**

Keep the phrase, and keep the old output too. With async tools on the Messages API, when the last `user` message holds a progress update for a call and a new running or final result arrives, replace that block with one containing the output of both and the new result's `status`. Sending only the newest text loses the update's output.

"So far" can stay because the API tells Claude a late result's `status`. If the new result is still running, the merged block looks like this:

```json
{
  "type": "tool_result",
  "tool_use_id": "toolu_01",
  "status": "running",
  "content": "120 passed so far. Next batch: 60 passed, 1 failed: test_cart"
}
```